`destination_id` is the only path parameter of the Claude API's beta Delete a Telemetry Destination endpoint. It is a string that holds the ID of the destination to delete, and such IDs have the form `tdst_...`. The value fills the last segment of the path `/v1/organizations/telemetry_destinations/{destination_id}`, which is called with the `DELETE` method. The destination it names can't be restored after the call.